**Saw `schema_enforcement_failed` in a log. What is it?**

*One response out of a large run on Claude Sonnet 5.6, using strict tool use. Never saw this value on the older Sonnet.*

It's a stop reason that Claude Sonnet 5.6 can return when a response doesn't match your schema, which is rare. Claude Sonnet 5.5 doesn't return it, so older handling code won't expect it. The stop reason applies to both structured outputs and strict tool use. On Amazon Bedrock the same situation produces an error instead of this stop reason. Read the stop reason first, and only then parse the JSON or run the strict tool call. When the value is `schema_enforcement_failed`, send the response down a failure path instead of using it.